**I added `time_bucket_width=1m` for a three-day window and skipped `ending_at`. Why isn't that a valid Usage and Cost Analytics API request?**

It breaks two rules of this beta API. Whenever `time_bucket_width` is set, `ending_at` becomes mandatory. With per-minute buckets, a request may also span no more than 24 hours, so three days takes three requests.

Dropping the parameter won't give you daily rows as a fallback. The legacy Usage and Cost API defaulted `bucket_width` to `1d`, but `time_bucket_width` has no default, and leaving it out returns totals for the whole range. For one row per day across your window, ask explicitly:

```
starting_at=2026-09-01T00:00:00Z&ending_at=2026-09-04T00:00:00Z&time_bucket_width=1d
```